The team behind a helpdesk assistant wants one code path in which every Claude call states its payer outright, so a reviewer never has to infer it from a missing field. Some replies are charged to the client company and some are on the house.

Linked billing, in beta for Claude Platform OAuth apps, allows this through the `billing_policy` body field, where `bill_to` set to `"self"` means that the team's own organization pays. Stating it explicitly has a condition: the request needs the `user-profiles-billing-2026-10-01` beta header, even though nobody else is being charged. In the Python SDK, that means the beta Messages method:

```python
client = anthropic.Anthropic()

message = client.beta.messages.create(
    model="claude-opus-5-6",
    max_tokens=1024,
    messages=[{"role": "user", "content": "Hello, Claude"}],
    betas=["user-profiles-billing-2026-10-01"],
    user_profile_id="uprof_01HV9Z",
    billing_policy={"type": "billing_policy", "bill_to": "self"},
)
```

The `user_profile_id` identifies the client company's profile and keeps the call counted in its usage.